The wrong-path detector is a check in the Video SDK runbook of the partner-built Zoom plugin, in Anthropic's `knowledge-work-plugins` repository. It separates the Zoom Video SDK flow from the REST and Meeting SDK approaches. An implementation that asks for `meetingNumber` or uses `join_url` is not in the Video SDK flow. One that creates resources via `/v2/meetings` for its join flow is on the REST/Meeting path.